After three people have replied and forwarded, a long email chain reaches a customer service representative at a casting plant. The top message says little, and she cannot tell which one holds what the buyer really wants. The customer-inquiry-intake skill in Anthropic's Claude for Manufacturing plugin lists this as one of five ways a request for quotation (RFQ) arrives: a forwarded thread where the requirement is in the fourth message down.

The skill tells Claude to do three things. It reads the whole thread. It cites the message each field came from. It does not treat the latest message as the requirement just because it is the latest. With those citations, the representative can see which message supplied each value and check it there, even when the requirement sits well below the top of the chain.